**Q: I saved our Claude Code settings in the Enterprise Admin Console, so every developer is now covered automatically, right? If not, where's the switch that forces them to log in?**

Coverage isn't automatic, and the console has no such switch. In a Claude Desktop third-party (3P) organization, each developer chooses whether to sign in to the organization from Claude Code. Someone who doesn't sign in, or who signs in with other credentials, runs Claude Code in the terminal and in VS Code without your console settings.

You can require the sign-in by deploying a small Claude Code managed settings file to the developer's computer. Weigh the side effect before doing so: that file also stops Claude Desktop from working on the same computer.